**Knowing when connector usage results are exhausted**

Connector usage for a Claude Enterprise organization arrives in pages, using cursor-based pagination. After reading the connector activity rows in the `data` array, a client checks one other top-level value: a string means another page exists, and null means there is nothing more to fetch. That value is `next_page`, returned by the beta Get Connector Usage endpoint (`GET /v1/organizations/analytics/connectors`, `read:analytics` scope). The cursor is opaque, so clients should not parse it. A final page ends like this:

```json
"next_page": null
```